**Q: Is there a parameter that forces a final screenshot after a group of computer use actions? Claude Opus 5.5 usually takes one, but "usually" isn't what I want.**

Ask for it in the system prompt. A batch action is a turn in which Claude requests several `computer_toolset_20260801` member calls at once. To have each batch close with `screenshot`, say so directly, as in this Python SDK call:

```python
response = client.messages.create(
    model="claude-opus-5-5",
    max_tokens=4096,
    system="End each group of actions with a screenshot so you can verify the result before continuing.",
    messages=messages,
    tools=[{"type": "computer_toolset_20260801"}],
)
```

Your application has its own option too. When a batch ends without a screenshot, it can attach one as an extra `image` block on the batch's last result.